**Editing a telemetry list from an AWS setup**

Rafael's insurance-software team uses Claude Platform on AWS. He needs to take a workspace off a telemetry destination's list, and the snippet a friend sent him points at `api.anthropic.com` with an Anthropic API key. Rafael works with AWS credentials.

On Claude Platform on AWS, the Remove a Telemetry Destination Workspace call goes to a regional AWS host and is signed with SigV4, AWS's request signing:

```bash
curl https://aws-external-anthropic.$AWS_REGION.api.aws/v1/organizations/telemetry_destinations/$DESTINATION_ID/workspaces/$WORKSPACE_ID \
    -X DELETE \
    -H 'anthropic-version: 2026-10-21' \
    --aws-sigv4 "aws:amz:$AWS_REGION:aws-external-anthropic" \
    --user "$AWS_ACCESS_KEY_ID:$AWS_SECRET_ACCESS_KEY" \
    -H "x-amz-security-token: $AWS_SESSION_TOKEN" \
    -H "anthropic-workspace-id: $ANTHROPIC_AWS_WORKSPACE_ID"
```

Two workspace variables appear. `$WORKSPACE_ID` in the path is the `wrkspc_...` workspace being removed, while `$ANTHROPIC_AWS_WORKSPACE_ID` fills the `anthropic-workspace-id` header. `$DESTINATION_ID` is the destination's `tdst_...` ID. Under an `include` list the removed workspace's spans stop going to the destination, and under `exclude` they start.